**I'm writing a setup checklist for dynamic workflows in Claude Managed Agents. So far it has one item: "enable workflows in config." What am I missing?**

A second item, which goes in the system prompt. Dynamic workflows, where the agent runs many agents in phases as a background workflow run, take two pieces of setup:

1. Set `workflows: {type: "enabled"}` in the agent's `multiagent` object:

```
multiagent: {type: "multiagent_20261001", workflows: {type: "enabled"}}
```

2. Add a line to the system prompt that says when the agent should start a workflow run.

The first piece turns the feature on for the agent, and the second tells it which situations call for a run. Both belong to the agent config, where `system` is a top-level field on `POST /v1/agents`.